Ten named options are on offer when Claude styles an artifact with a pre-set theme from Anthropic's skills collection: Arctic Frost, Botanical Garden, Desert Rose, Forest Canopy, Golden Hour, Midnight Galaxy, Modern Minimalist, Ocean Depths, Sunset Boulevard and Tech Innovation. Each name stands for a color palette and font pairing, and together they make up the pre-set list of theme-factory, a skill in the anthropics/skills repository on GitHub.